**Hi! I'm building a little admin screen and I'd love the user profiles from the Claude API to be alphabetical instead of by date. Is that possible, and what happens to lowercase names or profiles with no name at all?**

It is possible. `GET /v1/user_profiles` has an `order_by` query parameter that picks the sort field, with two choices: `created_at`, the default, which sorts by when each profile was created, and `name`.

With `order_by=name`, the comparison ignores the case of ASCII letters, so "alice" and "Alice" are not separated by capitalization. Profiles that have no name go to the end, and they stay there whether you sort ascending or descending. Since the direction defaults to `desc`, add `order=asc` for A-to-Z order:

```bash
curl "https://api.anthropic.com/v1/user_profiles?order_by=name&order=asc" \
    -H 'anthropic-version: 2026-10-21' \
    -H "Authorization: Bearer $ANTHROPIC_API_KEY"
```